The webhook events reference for the Zoom Chatbot API is a file in the Team Chat skill of the partner-built Zoom plugin, which lives in Anthropic's knowledge-work-plugins GitHub repository. Its path is `partner-built/zoom-plugin/skills/team-chat/references/webhook-events.md`. The file names five common event types that a chatbot developer will handle: `bot_notification`, `interactive_message_actions`, `chat_message.submit`, `bot_installed` and `app_deauthorized`. After that list comes a short checklist for writing the handler that receives the events.